For an admin dashboard at a university lab, Hana is designing a table to hold whatever Anthropic sends back when the lab registers a trusted token provider. She would rather define every column now than patch the schema later.

The call is Create Federation Issuer (`POST /v1/organizations/federation_issuers`), a beta Claude API endpoint that adds an OIDC issuer for workload identity federation. Its 200 response has fifteen fields:

- Identity: `id`, `type`, `name`, `issuer_url`
- Token verification: `jwks`, `check_jti`, `max_jwt_lifetime_seconds`
- Signing-key polling: `poll_status`, `jwks_polling_disabled_at`
- History: `created_at`, `created_by_actor_id`, `updated_at`, `updated_by_actor_id`, `archived_at`, `archived_by_actor_id`

Hana should allow nulls in `poll_status`, `jwks_polling_disabled_at`, `archived_at` and the three actor ID columns. Making the request requires an `org:admin` OAuth access token; an Admin API key will not be accepted.